**My gateway needs to route MCP tool calls by region, but the region is buried in the JSON arguments. Can my server get it surfaced as a header?**

Yes. In Model Context Protocol (MCP) revision 2026-07-28, a server may mark specific tool parameters to be mirrored into HTTP headers. Add the `x-mcp-header` extension property to that parameter's schema inside the tool's `inputSchema`:

```json
"region": {
  "type": "string",
  "description": "The region to execute the query in",
  "x-mcp-header": "Region"
}
```

The property's value is only the name portion. The client builds the full header name as `Mcp-Param-{name}`, so `"Region"` becomes `Mcp-Param-Region`. Conforming Streamable HTTP clients then send the argument's value in that header, where your gateway can read it without parsing the body.